Closing the quarter costs Omar, a controller at a furniture maker, most of an afternoon: he pastes figures into several tabs, types the formulas, fixes number formats and redraws the charts.

Claude's Excel Skill (`xlsx`) is suited to this kind of work. According to the Claude Cookbook notebook "Claude Skills for financial applications" (October 15, 2025), the Skill generates multi-sheet Excel workbooks that automatically include formulas, formatting and charts. Its financial dashboards can cover Profit & Loss statements with year-over-year comparisons, balance sheet analysis, cash flow tracking and KPI visualizations, tasks that would typically take hours by hand.

Omar's developer calls it through the beta Messages API in the Anthropic Python SDK (2.0.0 or later), with the model `claude-sonnet-5-5` and the code execution tool. The request describes the dashboard in the prompt and selects the Skill like this:

```python
container={"skills": [{"type": "anthropic", "skill_id": "xlsx", "version": "latest"}]}
```